Marcus runs staff training at an insurance firm, and his director has asked how far employees have got with their courses about Claude. He would like to pull the answer programmatically for the whole organization.

The Claude API's Organization endpoints include List Academy Enrollments, which lists the Academy Enrollments of the organization's members. The request is a GET with no IDs in the path:

```
GET /v1/organizations/academy/enrollments
```

An Academy Enrollment shows one member's progress in one Claude Academy course. The unit is a pairing of a person and a course, so an employee's progress in two courses is shown by two separate enrollments. Marcus can read the returned enrollments by member to report on individuals, or by course to report how a given Claude Academy course is going across the firm.